`header_names` is a read-only List of String on the `anthropic_beta_telemetry_destination` data source in the Anthropic Terraform provider. It lists the names of the request headers registered on an OpenTelemetry destination, the headers sent with every delivery to its OTLP/HTTP endpoint. Only names appear. Header values are write-only and are never returned.

```hcl
output "header_names" {
  value = data.anthropic_beta_telemetry_destination.example.header_names
}
```